An astronomy club's volunteer programmer publishes a Model Context Protocol (MCP) server for telescope bookings at an address anyone on the internet can reach. He has three uses in mind: a small chat widget, an agent that rearranges the week's schedule, and casual questions typed into claude.ai.

Since the server is internet-reachable, Claude can connect to it directly, and there are three ways to do so:

- The Messages API MCP connector, for the widget built on the Messages API.
- The Claude Managed Agents MCP connector, for the scheduling agent built on Claude Managed Agents.
- A custom connector in claude.ai, for questions asked there.

None of these needs an MCP tunnel. Tunnels give Claude a path to servers inside a private network; they are in research preview on Claude Platform and available in Claude Enterprise, and the club's public server falls outside their purpose.